A help-desk technician has two tickets about Claude Desktop on 3P (third-party). The company set the starting effort to `high`, yet an analyst's chats open at `low`, and a developer's sessions in Code open at `medium`.

Both follow from the precedence rules of `defaultModelEffort` (since version 2.110.0), the key that sets the effort level for the default model, the first one listed. The analyst once picked `low` herself, and a user's own effort choice for that model still applies unless `alwaysStartWithDefaultModel` is on. Turning it on starts each new conversation or task on the default model and effort, and users can then change both.

```json
{
  "defaultModelEffort": "high",
  "alwaysStartWithDefaultModel": true
}
```

The developer's case needs a different check. In Code, the `CLAUDE_CODE_EFFORT_LEVEL` environment variable or `effortLevel` in Claude Code's settings takes priority over `defaultModelEffort`, so the technician should look for either one.